A releases channel may not show every change that affects card declines. At the made-up web shop in anthropics/oncall-kit, pushes of risk rules did not appear in #releases, so a responder who looked only there could miss them and needs to open the rules changelog directly. The warning belongs to the Timeline step of the fictional `references-card-declines.md`, which lines up the moment declines began against both the deploy window and risk-rule changes.